**Q: What setup does Claude Code need before I can just give it a GitHub issue or PR number?**

One of two things: the gh CLI (GitHub's command-line tool, at https://cli.github.com) authenticated, or GitHub added as a claude.ai connector. Either option satisfies the requirement, and it applies to both of these prompts from the Claude Code prompt library.

To work an issue end to end:

```
read issue #312, implement the fix, and run the tests
```

To review a pull request:

```
review PR #247 and summarize what changed, then list any concerns
```

The numbers `#312` and `#247` are examples, so replace them with the issue or pull request from your own repository before sending.